# Handover memo: moving the reply-handling code from PHP to Rust

To the engineer taking over the contact extractor:

The service calls `claude-opus-5-6` with structured outputs, the Claude API feature that makes a response match a JSON schema. Our schema is generated at runtime, so neither codebase has a type for it. These notes cover how each SDK hands back the result.

**What the PHP SDK version does.** The reply is JSON text stored in the `text` property of an `\Anthropic\Messages\TextBlock` inside `$message->content`. Once that block is located, one call decodes it:

```php
$contact = json_decode($textBlock->text, associative: true);
```

The array holds typed values. Our logs show `plan_interest` as the string "Enterprise" and `demo_requested` as the boolean `true`.

**What replaces it in the Rust SDK.** You don't need to search the content blocks, because the response offers `parse_output()`:

```rust
let response = client.messages().create(params).await?;
let contact: Value = response.parse_output()?;
```

Keep the `Value` annotation. It gives you generic JSON, the practical choice while no Rust struct corresponds to the schema.

**The header for the new file.**

```rust
use anthropic::{
    Client,
    types::messages::{JsonOutputFormat, MessageCreateParams, MessageParam, Model, OutputConfig},
};
use serde_json::{Value, json};
```

Put `#[tokio::main]` above an async `main` and have it return `anthropic::Result<()>`, so that both `?` operators above can pass errors upward.

**One caution about generated schemas.** Unsupported schema features cause a 400 error. If the generator ever emits a constraint such as `minimum`, apply `anthropic::json_schema::transform()` to the schema before sending it, and the constraint ends up in that field's description. Also confirm that each generated object has `additionalProperties` set to `false`, and strip keywords from outside JSON Schema, such as OpenAPI's `nullable`.